Among its tips for affinity mapping, a collaborative method of clustering research notes by similarity, Anthropic's synthesize-research skill (product-management plugin, anthropics/knowledge-work-plugins repository) addresses oversized clusters, outliers and the value of the exercise. A cluster that gets too large probably contains multiple themes and should be split. Outliers are interesting, so not every observation should be forced into a cluster. The skill also holds that the process of grouping is as valuable as the output, since it builds shared understanding.